A museum's audio-guide backend calls Claude Models on Google Cloud (Anthropic managed), and its maintainer wants a shell script that registers the monitoring service for traces. His terminal still has `ANTHROPIC_API_KEY` exported from another project, and out of habit he was about to run `ant auth login`.

What he is registering is a telemetry destination: an observability platform's OTLP endpoint plus the credentials for it. On this platform, destinations are managed with Google Cloud credentials, through the SDK, the CLI, or HTTP requests.

If the script uses the `ant` CLI, he should not sign in with `ant auth login`, and he should clear CLI credentials such as `--profile` and `ANTHROPIC_API_KEY`. If it uses cURL or another HTTP client, the requests go to the base URL for organization-level routes, which ends in `/claudeOrganization/invoke`.